**Q: Can I create Claude Tag Bundles from TypeScript code? And when did read-only repositories become available for them?**

You can. The Anthropic TypeScript SDK added support for creating and renaming Claude Tag Bundles in version 1.25.0, released on 2026-12-22. That release also added support for Claude Tag Bundle credentials and domains.

Read-only repositories came earlier: version 1.21.0, released on 2026-12-14, added them to Claude Tag Bundles. If your project sits on a version from 1.21.0 through 1.24.0, it has the read-only repository addition, but it needs 1.25.0 for creating Bundles, renaming them, and working with their credentials and domains.